The agent ID returned by `client.beta().agents().create` in the Anthropic Java SDK is a value meant to be stored and reused. Agents in Claude Managed Agents (beta) are persistent, so a single ID can back any number of later sessions. The application passes the saved ID to every `client.beta().sessions().create` call. It should not call `agents().create` in the request path, meaning the code that runs while a request is being handled.